**One brand, three kinds of file**

A slide needs templates and layout rules, a spreadsheet needs cell formatting and chart defaults, and a PDF needs page layout and section formatting. Treating PowerPoint, Excel and PDF separately in this way is how Anthropic's claude-cookbooks repository writes the document standards for its sample company, Acme Corporation. The three sets of rules appear in the example custom skill called `applying-brand-guidelines`.